Lowering cost by giving up some intelligence has a price that cannot be read from the bill: the drop in quality shows only once the eval has been run. For that reason a Claude API cost review quotes a low and a high figure for such a change. It locates the largest concentrations of spend, applies the tradeoff curves published on the Cost Optimization page, and carries the resulting span as the effort/model ceiling.